**I assumed the hillclimb delta was just one variant's overall score minus the baseline's. How is it really calculated?**

The `PairedDelta` in the hillclimb state schema (v2) is built case by case, which matters for its confidence interval. A rep is one repetition of an eval case. The calculation has three steps:

1. Keep the cases that are present in both the variant and the reference.
2. For each of those cases, take the mean across the variant's reps and subtract the mean across the reference's reps.
3. Compute a confidence interval over that list of per-case deltas.

The average of the deltas is stored as `mean`, and the Wald interval bounds go in `ci_lo` and `ci_hi`. For the entries under a variant's `paired` field, the reference is the baseline, which is the first variant listed.